**When Claude can't look things up online**

Analysts at a consultancy complain that Claude no longer searches the web and won't open an industry news site. Their admin, Sunita, recently deployed Claude Desktop on 3P, the desktop app on a third-party provider, and chose Amazon Bedrock.

The two symptoms have separate causes. Web search depends on the provider: Google Cloud and Microsoft Foundry offer native search, while Amazon Bedrock doesn't, so Sunita has to add a search provider. Web fetch, which opens pages, depends on her own settings. In Chat and Cowork, fetch reaches only the hosts an admin allows, so the news site must be among them.

She should also tell users coming from Claude Enterprise that search may look different and that Claude may only be able to open approved sites.